**Misconceptions about tuning a Claude app with `/claude-api hillclimb`**

Hill-climbing here means improving a Claude-powered app through rounds of change and measurement against a fixed eval. Four beliefs about it lead developers astray.

**"Trying a few prompts by hand is close enough to an eval."** Changes made with no eval amount to editing and hoping. If there is no eval script, hill-climbing does not start. The `/claude-api build-eval` flow comes first, and the loop begins only after it has yielded a script and a baseline number.

**"If the eval prints a score, the score is right."** A harness can run cleanly and still mislead, so that possibility should be excluded before any round is spent. A broken measurement is worse than having no hill-climb: the rounds raise an artifact, the result looks like victory, and nothing real ships.

**"A model upgrade is ordinary prompt tuning with a different model name."** When the purpose is migration, that is, moving to a newer Claude model and adapting prompts to it, the proposed changes should reflect that model's breaking changes and its shifts in behavior.

**"A pass is a pass, whichever attempt produced it."** Some runners retry failed cases. For hill-climbing, scoring is strict per attempt, so a case that succeeded only when retried is recorded as a fail unless the user chooses otherwise. Find out whether the runner retries and which attempt supplies the stored grade, transcript and usage.